**Do we run out of credits on a sales-assisted Claude Enterprise plan?**

*I've heard Claude Enterprise shuts everyone off when the credits run dry. We're sales-assisted. How do I check our balance so a power user doesn't lock us out?*

That behavior belongs to self-serve plans. A sales-assisted Claude Enterprise plan has no credit balance to check or deplete. Each member's usage is metered and added to one monthly invoice, which shows your organization's usage for that billing period.

So a power user's heavy consumption doesn't block colleagues; it makes the invoice larger. If you want a ceiling on that bill, set spend limits in Organization settings > Usage. Keep in mind that reaching a limit does stop usage until the next billing period starts or an owner raises it.